**Q: I'm passing tools to Claude from Python. Is there a setting that controls how Claude calls them, or is it all up to the prompt?**

There is a setting: the `tool_choice` parameter. In Claude tool use, `tools` lists the tool definitions that Claude can call, and `tool_choice` specifies how you want Claude to call them. Both go into the same `client.messages.create` call in the Anthropic Python SDK:

```python
response = client.messages.create(
    model="claude-haiku-5-5",
    messages=messages,
    max_tokens=2048,
    tool_choice={"type": "auto"},
    tools=[web_search_tool],
)
```

Here `messages` is your conversation and `web_search_tool` is a tool definition. The possible types are `auto`, `tool` and `any`. Claude Haiku 5.5 accepts all three, while Claude Opus 5.5, Claude Sonnet 5.5 and Claude Fable 5.1 reject `tool` and `any` with a 400 error.